**Why one person saw Cowork on mobile before another**

Two brothers run a landscaping business, and each has his own Claude account. In July 2026 the older one, who pays for the Max plan, opens Claude Cowork on his phone. The younger one, on a different plan, cannot find it and suspects something is broken.

The rollout order explains the gap. On July 7, 2026, Anthropic said in the claude.com changelog that Claude Cowork on web and mobile was being released gradually: "We're rolling this out over several weeks. The Max plan comes first, and more plans follow."

So the older brother's plan was at the front of the line, and other plans were due later. With a rollout spread over several weeks, access did not arrive for everyone on the announcement date. The release was labeled Beta and listed for Individual accounts.